A touring theater company's assistant helps the stage manager with several specialized jobs: building cue sheets, planning truck loads and preparing venue checklists. Each job has its own instructions, a small script and some reference files. The developer currently guesses the job from keywords and splices the matching text into the request.

Agent Skills fit this structure. A Skill is an organized folder of instructions, scripts and resources that Claude loads dynamically to perform a specialized task. Anthropic launched the feature on October 16, 2025 as a beta identified as:

```
skills-2025-10-02
```

Cue sheets, truck loads and checklists would each become one folder, and dynamic loading takes the place of the keyword splicing. One condition applied to every Skill at that launch: the code execution tool had to be enabled. A request from the theater assistant therefore needed both the beta and code execution.